A customer discussing an insurance quote with a Claude support chatbot might leave the chat and come back to it afterward. For the conversation to keep its continuity, what was established earlier needs to be maintained across that gap. The HTTP service that wraps the chatbot code can take on this job, and the characteristic is known as context retention.